**Scenario: a team outgrows its restricted runner pool**

The platform team's Slack channel runs Claude Tag sessions on a self-hosted runner pool that only some members may use, a *restricted pool*. An engineer wants to move the channel to the pool that everyone shares, and a second, newly formed team wants the restricted pool for its own channel. Both try the Claude Tag API, a beta for Claude Enterprise organizations only.

The engineer reads the platform channel first. Its `environment_id` shows the pool's `ccpool_` ID, with nothing special about the read. Sending that same ID back to the channel makes no change to the environment.

She then writes the shared pool's ID. Putting a level on a pool that every member may use is normally allowed, but this channel currently sits on a restricted pool, so the request returns `400` with `runner_pool_restricted`. Clearing the environment fails the same way.

Meanwhile, the second team tries to put its already set-up channel on the restricted pool with an update and also receives `400` with `runner_pool_restricted`. Had that team made the request while setting up a fresh channel, the `error_code` would have been `slack_channel_set_up_settings_refused`, the same code that a setup refused over reply mode carries. An update refused over reply mode, by contrast, has no `error_code`.

Both moves belong to an organization owner, who takes channels and workspaces onto or off a restricted pool in claude.ai, under **Organization settings > Claude Tag**. The API remains useful for other levels: a channel or workspace that isn't on a restricted pool can be pointed at the shared pool directly.